Removing a session that is no longer wanted takes one line in a Java application that uses Claude Managed Agents. Sessions and environments are deleted through different beta services of the Anthropic Java SDK: environments through `client.beta().environments()`, sessions through `client.beta().sessions()`. For a session, the call is `delete` with the session's ID.

```java
// Delete a session
client.beta().sessions().delete(session.id());
```